**Q: My understanding is that Helena by Enrich Labs can actually run ad campaigns, not just report on them, but only if I ask. Have I got that right?**

Yes. The Claude marketplace listing for Helena by Enrich Labs, a plugin that connects Claude to an autonomous AI marketing agent, describes two kinds of paid-ads work. Helena analyzes ad performance. It also launches, manages and optimizes campaigns, and the listing attaches the condition "when requested" to those three actions. The ad platforms named are Google Ads, Meta and TikTok Ads. A user could therefore ask Helena to analyze how a Google Ads campaign is performing, and then ask it to optimize that campaign.